**`/clear` in Claude Code**

`/clear` starts a fresh conversation in Claude Code while keeping project memory. That memory lives in `CLAUDE.md`, a plain markdown file in which a project records things like its commands, conventions and constraints for Claude. Since `CLAUDE.md` carries the durable context forward, the chat history does not have to. The command is typically run when switching from one task to another.

```
/clear
```